**I turned on `networkPolicy.egress.enabled`, but the tunnel pods seem unrestricted. What am I missing, and what does an empty server list mean?**

Start with your network plugin. In the Claude Enterprise MCP tunnel Helm chart, `networkPolicy.egress.enabled: true` limits the tunnel pods' egress only if the plugin enforces NetworkPolicy.

Next, look at `networkPolicy.egress.mcpServers`. While that list is empty, the policy allows all pods in the release's namespace. That default ends as soon as you add the first entry. From then on, list every MCP server that you route to, including the ones that share the release's namespace.